While estimating spend for an apartment-maintenance request sorter, a developer assumes the model will never reason before answering because the requests say nothing about it. Leaving the thinking option unset keeps thinking at the model's default, which can still use it. On Anthropic's 20-issue triage job, with no thinking option set, Claude Sonnet 5.5 used thinking in 38% of requests across its sessions with the 5-minute prompt cache and no pauses. Claude Sonnet 5 used it in about a third: 41 of 121 requests with caching off and 40 of 120 with caching on. On the same job, Claude Opus 5.5 at its default `medium` effort used thinking in 79% of requests. The developer's estimate should allow for thinking on a share of requests, and that share varies with the model chosen.